**The order for retiring an EFS bucket**

Stopping use of a customer-owned Amazon S3 bucket in Enterprise Frontier Safeguards (EFS, in beta) follows a fixed order. Take the bucket off each workspace first. Keep the bucket while it drains, meaning while its status shows as **Draining**. Remove Anthropic's access to it last. The first step has a consequence for the workspace itself: one that stops sending Sealed Safety Data to your bucket leaves EFS.